You may know exactly which task you want a Claude plugin to handle and still have no wish to write its skill files. For that situation, the Claude apps can open a fresh conversation with the plugin request prefilled and waiting for you to send. In the Claude desktop app, it may be a new Cowork task that opens with the request. To get this, open the **Add** menu on your plugins page and pick **Create with Claude**.